**Where the `INVALID_JSON` pattern does not apply**

The `INVALID_JSON` pattern returns unparseable tool input to Claude in a `tool_result` with `is_error` set to `true`, and it belongs to fine-grained tool streaming in the Claude Messages API. It has one exclusion: a strict tool call whose block stays open. A strict tool's call can be left open with its input cut short, even with fine-grained streaming on. For such a call, send no error result and leave the call out of your next request.